**Run status on the Scheduled pages**

The **Scheduled** pages in the Claude and Code tabs of Claude Desktop on third-party (3P) show the status of each scheduled task's latest run, and so does each task's own page. A scheduled task is a prompt that a user saves with a schedule. Statuses include **Last run failed, will try again**, **Needs input**, **Waiting for you to sign in**, and **Didn’t run**. The user can read them without opening the run.